A data engineer submits product descriptions to Claude as grouped jobs from a Rust program. One morning he launches a job with the wrong prompt and needs to look it up, stop it and remove it.

Message batches in the Anthropic Rust SDK (`anthropic-sdk-rust`) are managed through `client.messages().batches()`. Three methods return a `MessageBatch` when awaited:

- `create(BatchCreateParams)` calls `POST /v1/messages/batches`.
- `retrieve(BatchRetrieveParams)` calls `GET /v1/messages/batches/{message_batch_id}`.
- `cancel(BatchCancelParams)` calls `POST /v1/messages/batches/{message_batch_id}/cancel`.

To find the mistaken batch among the others, he uses `list(BatchListParams)`, which calls `GET /v1/messages/batches` and returns `Page<MessageBatch>`. Cancelling and deleting are separate operations: `delete(BatchDeleteParams)` calls `DELETE /v1/messages/batches/{message_batch_id}` and returns a `DeletedMessageBatch`.